**One measured run is the minimum**

No estimate of what it costs to evaluate a Claude app should be given until the app has actually been run and measured at least once. The reason is the size of the typical miss: predicted token counts tend to be wrong by a factor of 3-10×, so a budget built on them can be far from the real bill. Quoting a figure without that run is what is meant by guessing at cost.